# `options.readRegistryPolicy` in `resolveSettings()`

`options.readRegistryPolicy` is a synchronous function you give to the alpha `resolveSettings()` function of the TypeScript Agent SDK on native Windows. It returns the string in the policy registry value named `Settings` from each hive, with `null` for a hive that has no value, so the SDK doesn't start `reg.exe`. Should the function return `undefined` or throw, the SDK starts `reg.exe`. The option defaults to `undefined` and requires Agent SDK v0.3.345 or later. Its type is:

```typescript
() => { hklm: string | null; hkcu: string | null } | undefined
```